**The Claude Code Monitoring reference and the Agent SDK**

The Claude Code Monitoring reference lists OpenTelemetry metric names, event names, and attributes. Those lists apply to the Claude Agent SDK as well. The reason is architectural: the Agent SDK runs the Claude Code CLI as a child process, and that CLI is the component that emits telemetry, so the data coming from an SDK agent is the same data Claude Code emits.